`query_model` is the resolVI model returned by `load_query_data` when a new spatial sample is mapped to a trained resolVI model (`scvi.external.RESOLVI`). The spatial transcriptomics reference of the scvi-tools skill, in the Bio-Research plugin of anthropics/knowledge-work-plugins, fine-tunes it on the query data with `max_epochs=20`. It then calls `predict` with `num_samples=3` and `soft=False`, the setting that returns cell type labels; `soft=True` returns probabilities.

```python
query_model = model.load_query_data(query_adata, reference_model=model)

# Fine-tune on query
query_model.train(max_epochs=20)

# Get predictions for query
query_labels = query_model.predict(query_adata, num_samples=3, soft=False)
```